**The order of preparation for a Claude moderation project**

To know what a moderation system must catch and what it must let through, begin with concrete samples rather than with development. Write posts that deserve a flag, posts that do not, and difficult borderline cases. Next, look back over everything and derive clearly defined categories from it. Only after these steps does building start. This preparation, generating examples of content to moderate, comes first when using Claude for content moderation.